Routing in a history-of-medicine tutoring chat is stateless: every message goes to Claude Opus 5.5 on the Claude API, and anything declined is resent to Claude Opus 4.8. In one student's session, message after message takes that two-step path.

A way to control this spend is to stay on the fallback model, the one that answered after the refusal. The developer stores, per conversation, which model answered, and sends that conversation's later turns straight to it. This saves an attempt that is likely to be declined again, along with that attempt's charge when the refusal would have been billed.

There is a price for it. Those later turns no longer go to Claude Opus 5.5, so the developer gives up the first model for them and has to decide whether that is acceptable for the tutor.